**I'm pretty confused. Our network team swears `claude.ai` is open on the proxy, yet people here can't get the site or the Claude Desktop app to come up. What else could be in the way?**

Ask them to look for blocked requests to Anthropic's CDN hosts. Both claude.ai in a browser and Claude Desktop load application code and user content from content delivery network hosts that are separate from `claude.ai`. When a network allows `claude.ai` but blocks those hosts, both apps can fail to load. The CDN hosts include `assets-proxy.anthropic.com` and the `*.claudeusercontent.com` origins that serve artifacts. Have the team allow those alongside `claude.ai`, then try loading the apps again.